Who runs an interim analysis, who reviews it, whether those people are unblinded and how blinding is preserved are questions a protocol should answer when interim analyses are planned. It should also give the types and timing of the analyses and of any halting guidelines. A trial to which this does not apply marks it not-applicable. These questions belong to Section 9.4.6, Planned Interim Analyses, of the FDA clinical protocol template in Anthropic's anthropics/healthcare clinical-trial-protocol skill.